Ravi's TypeScript MCP server for a slide library answers clients on old and new protocol revisions. Before asking for a deck, his handler needs to know whether this particular caller is able to send one.

Anthropic's sample for file uploads from Claude (`@modelcontextprotocol/server` 2.4.0, experimental extension `io.modelcontextprotocol/files`) reads what each call declares from `ctx.mcpReq.envelope`. The extension's settings sit under the client capabilities:

```ts
const FILES = "io.modelcontextprotocol/files";
const envelope = (ctx.mcpReq.envelope ?? {}) as Record<string, any>;
const isNew = envelope["io.modelcontextprotocol/protocolVersion"] >= "2026-07-28";
const settings = envelope["io.modelcontextprotocol/clientCapabilities"]?.extensions?.[FILES] ?? {};
const declared = !isNew || "revision" in settings ? {} : settings;
```

Two cases count as declaring neither upload nor download. One is a call whose protocol version is older than `"2026-07-28"`. The other is a call whose settings contain a `revision` field, because this server knows no `revision`. In both, `declared` is an empty object.